**Q: The "Set up endpoint" box for Inference hooks only wants a URL. No headers, no test button. Did I open the wrong dialog?**

It's the right one; those controls come later in the sequence. On the Inference hooks settings page in claude.ai (Claude Enterprise only), connecting your AI security server goes like this:

1. Click **Configure** to open **Set up endpoint**.
2. Enter the **Endpoint URL**, which must be `https://`, and click **Next** to save.
3. Copy the webhook signing secret that appears and store it securely. It is revealed once.
4. Click **Next** again. The endpoint dialog reopens with **Custom request headers** and **Test connection** added.
5. Click **Save** to store any headers you entered.

After an endpoint has been saved, the button reads **Edit** instead of **Configure**.